Claude for M365, the set of Claude-powered add-ins for Microsoft 365, supports three basic kinds of activity. A user can chat with Claude about whichever file or email is currently open. The user can also ask Claude to read content or to edit it. Finally, work can be moved between Excel, PowerPoint, Word, and Outlook. All three happen without leaving the app.